**Q: Tool names for adjusting stock, approving a PO and confirming tasks in AGRI?**

The Claude marketplace listing for the agri-mcp.tcit.cl connector, which lets Claude work inside the AGRI cloud farm-management platform, includes one tool for each of those actions:

- `agri_adjust_inventory` adjusts inventory.
- `agri_authorize_purchase_order` authorizes a purchase order.
- `agri_confirm_tasks` confirms tasks.

These match capabilities that the listing describes in prose: adjusting inventory, authorizing purchase orders and confirming daily crew work. Authorizing has a separate tool from creating, since new purchase orders have their own tool, `agri_create_purchase_orders`. All of them run with the connected AGRI user's permissions.